A yoga instructor teaches online classes over Zoom and is tired of taking attendance by hand. She would like her booking site to note when each student arrives and when each one drops off, and her nephew, who maintains the site, needs to know what Zoom reports.

Two webhook events answer this. A webhook event is a notification that Zoom sends when an action occurs. According to the webhooks reference in the Zoom plugin, a partner-built Claude plugin in anthropics/knowledge-work-plugins, Zoom sends `meeting.participant_joined` when a participant joins a meeting and `meeting.participant_left` when a participant leaves.

Her nephew has the site check the `event` field of each incoming notification. The value `meeting.participant_joined` is logged as an arrival, and `meeting.participant_left` is logged as a departure. Both names belong to the reference's meeting events, alongside `meeting.started` and `meeting.ended`.